A team that runs an internal reporting tool has an agent writing spreadsheets on its self-hosted Claude Managed Agents server. The agent starts misbehaving, someone halts it, and the next morning the half-finished spreadsheets are nowhere to be found.

The explanation lies in where the files were stored. Each session works in a sandbox, which is a container or pod, and a session may also have a `/workspace` volume. A session without that volume keeps its files only in the sandbox, so the files go when the sandbox goes. Pausing an agent ends the sandboxes of its sessions, idle ones included. Unpausing doesn't bring back processes, logs, or files outside a `/workspace` volume.

When the files matter and there is time, check whether the session has a `/workspace` volume before pausing. If it has none, copy the files out of the running container or pod first.